Deepak manages a small dog-grooming salon and hesitates each time he opens an AI chatbot. Appointment reminders, replies to unhappy customers and price lists could all go to it, yet he has no consistent way to decide whether a given job should involve AI at all, or in what manner.

His question falls under the Delegation-Diligence loop, taught in the Claude Academy course "AI Fluency for small businesses". The loop joins two of the four competencies in the AI Fluency 4D Framework (Delegation, Description, Discernment and Diligence), and it guides responsible choices about when and how to use AI. That is the part of the framework for Deepak to study before handing salon tasks to Claude or another AI system. The framework's other loop, Description-Discernment, has a different job: raising the quality of outputs through back-and-forth collaboration.